**Which one actually stops prompts being stored: ZDR or HIPAA readiness?**

ZDR does. Zero data retention on the Claude API prevents customer prompts and responses from being stored at rest after the API response is returned, except where storage is needed to comply with law or combat misuse.

HIPAA readiness takes another approach. Data can be retained, with safeguards that protect PHI (protected health information).

The two arrangements also cover different sets of features, so eligibility under one tells you nothing certain about the other. Context editing and the web fetch tool with dynamic filtering turned off, for example, are ZDR eligible but not HIPAA eligible. Check each feature you use against the ZDR column and the HIPAA column of Anthropic's feature eligibility table separately.